With Idira Secure Workload Access (SWA), Workload Identity Federation (WIF) works as a token exchange. The workload presents its JWT-SVID, the short-lived JSON Web Token that SWA issues to carry its SPIFFE ID, and receives an Anthropic access token for calling the Claude API. The exchange is available wherever the SWA Agent runs, which covers three kinds of environment: Kubernetes pods, virtual machines (VMs), and bare-metal hosts.